Attaching files from the Claude mobile app or claude.ai/code to a local Claude Code session sometimes ends with a file that can't be downloaded to the machine. A failed download doesn't block the send. Claude gets what you wrote plus the attachments that made it, and where the missing files would have been, Claude Code's Remote Control inserts a short note such as `[1 of 3 attachments did not arrive]`.